A scientist who wants a structured way to learn to work fluently with AI, in short sittings, can take a Claude Academy course whose lessons last only 2 to 7 minutes each. Most of those lessons are practical exercises done in Claude. The full program comes to 40 lessons and roughly 3 hours, and finishing it earns no completion badge. Its name is AI Fluency for Scientists, and it is in beta.